The Code Modernization plugin for Claude Code records usage numbers when one of its commands is typed: which command it was, how far that system had got, and what it runs on, namely the operating system, python status and version, and whether the folder's path has a space or unusual characters. A second hook runs when a turn ends and the counts changed. It reports the newest system's progress and how the last rule extraction went (agents started, lost, unverified), but only in a folder where the plugin has left files such as `INTENT.md` or `PREFLIGHT.md`.